**I'm new to this, so bear with me. If I add Rockhopper MCP from the Claude marketplace, what does my AI assistant actually get to see?**

Your assistant gets a connection to your team's governed spreadsheets, presentations and documents, meaning the files enrolled in your Rockhopper workspace. Through that connection it can pull three things about your critical files while you work: the latest version, the change history and the approval status. If you are in the middle of a larger task and need to know which version of a spreadsheet is current, how it has changed, or whether it has been approved, the assistant can fetch that from Rockhopper for you.